The eval-audit-and-sweep skill, from Anthropic's "Picking the Right Model" Code with Claude workshop, includes a review step after the sweep plots are generated. Claude is to read the PNG files back and look at them as a first-time viewer would. It checks two things: whether anything on the canvas is left unexplained by a legend, and whether any legend text states something already obvious from the entries. Problems of either kind are to be fixed before the user sees the plots.